A `data_refreshed_at` value from an earlier response makes a safe upper bound for `ending_at` in Claude Platform's Usage and Cost Analytics API (beta). The field marks where complete data ends, so a range that finishes at or before a value you have already seen gives stable results. This stability has a limit, because months that have closed can still be revised. Take billed amounts from the invoice.